**When you have to write your own worker**

Running an agent's bash and file tool calls on your own infrastructure takes a program called a worker, which is the core of a Claude Managed Agents (beta) self-hosted sandbox. A prebuilt worker exists, but on one cloud platform you author your own in its place. That platform is Claude Models on Google Cloud (Anthropic managed), so plan for worker development there.